**Who does what in the Smarter Drafter MCP workflow**

The Smarter Drafter MCP connects Claude to a firm's Smarter Drafter document automation engine for legal drafting. Its Claude marketplace listing assigns separate jobs to Claude and to Smarter Drafter, and the table compares them.

| Stage | Claude | Smarter Drafter |
|---|---|---|
| Choosing | Selects the template by identifying the right automation | Holds the automations in the user's account |
| Preparing | Retrieves the full field schema, the complete set of fields to be filled in | No step described |
| Gathering | Asks only the questions required to complete it | Receives the user's answers directly in its assembly engine |
| Generating | Does not generate the document | Always generates the document, deterministically |

Claude's work sits at the front of the process. It finds the automation that fits the request, retrieves the whole schema for it, and limits its questions to those needed for completion.

Smarter Drafter's work comes after that. The answers that the user gives in the conversation pass straight to the assembly engine, which produces the document. According to the listing, generation is always deterministic, and the outcome is identical to what the user would get by completing the form manually.

Delivery brings the two sides together. The finished document is returned inside the Claude conversation, in one of three formats: PDF, DOCX, or EML.